**What API access to a memory store is for**

API access to a Claude Managed Agents memory store lets an application read, edit, or delete memory documents, the files an agent has written to that store. Developers use it in three ways: to build a "What we know about you" page in their product, to sync memories into their own database, and to let a human reviewer correct something the agent got wrong. Memory stores are part of the public beta, and the API may change before general availability.